**`workflow.run_id` and `workflow.name` in Claude Code traces**

`workflow.run_id` on the `claude_code.llm_request` span identifies the Workflow tool run that spawned the requesting agent. Its value starts with `wf_`, and agents not spawned by a workflow do not have it. `workflow.name` gives the name of that workflow. In Claude Code's beta tracing, user-authored workflow names are replaced with `custom` unless tool details are enabled:

```bash
export OTEL_LOG_TOOL_DETAILS=1
```